Dev is a freelance interaction designer whose client material sits all over his laptop: an exported Slack thread in Downloads, kickoff notes on the desktop, screenshots somewhere else. He wants a spec that draws on all of it, not only the meeting notes.

The answer in Claude Cowork is a working folder, one folder on his machine that Claude reads from and writes to. Dev drags the files into it, for example `slack-export-checkout.txt`, `kickoff-notes.docx` and `current-flow-screens.png` in Design / Checkout-Redesign, and then points Claude at that folder, which appears in Cowork's chat bar. Claude reads the files and writes the assembled spec back to the same folder. Keeping all the context in one place means that threads, notes and screenshots carry equal weight.